Getting work moving again after a Claude Managed Agents session pauses at its spending cap takes an update to the session, not an event. A `user.message` is rejected with a 400 at the cap, a `user.interrupt` is accepted and ignored, and no other event resumes the session either. The paused work picks up by itself as soon as the platform accepts a change to the session's `budget`.